**Printing each tool call and the final answer in Python**

A log that shows which tool Claude called, with which arguments, and what it finally answered takes two branches in the `query` loop of the Python Claude Agent SDK. One branch handles `AssistantMessage` and scans `message.content` for `ToolUseBlock` instances, whose `name` and `input` give the tool and its arguments. The other handles `ResultMessage` and prints `message.result` only if `message.subtype == "success"`.

```python
from claude_agent_sdk import AssistantMessage, ResultMessage, ToolUseBlock

def show(message):
    if isinstance(message, AssistantMessage):
        for block in message.content:
            if isinstance(block, ToolUseBlock):
                print(block.name, block.input)
    elif isinstance(message, ResultMessage) and message.subtype == "success":
        print(f"A: {message.result}")
```